# How to benchmark structured outputs latency fairly on Claude Sonnet 4.6

A timing test of structured outputs (Claude API requests that include a JSON schema) can mislead if it mixes cold and warm requests. On Claude Sonnet 4.6, as on Claude Mythos Preview and all models numbered 5.5 or lower, a schema is compiled into a grammar that is then cached. Plan the test around that cache.

**Step 1: Record the first request separately.** The first use of a specific schema includes compilation time. Report it as the cold figure and leave it out of the average.

**Step 2: Take warm measurements within a day.** The grammar is cached automatically until 24 hours have passed since its last use, and requests in that window are much faster.

**Step 3: Freeze the structure.** Suppose the test uses this schema:

```json
{
  "type": "object",
  "properties": {
    "city": { "type": "string", "description": "City of the venue" },
    "seats": { "type": "integer" }
  },
  "required": ["city", "seats"],
  "additionalProperties": false
}
```

Adding a `country` property changes the structure and invalidates the cached grammar. Count the next request as a cold one.

**Step 4: Vary descriptions freely.** Rewriting `"City of the venue"` as `"City where the event takes place"` touches only a `description` field, which leaves the cache valid. Wording experiments can share one warm series.

**Step 5: Freeze the tools as well.** If the requests combine structured outputs with tool use, a different set of tools invalidates the grammar cache even when the schema is untouched. To compare two tool sets, give each its own cold request and its own warm series.